**Step 6 (Verify Outputs) of the nextflow-development skill**

Step 6 of the nextflow-development skill, in the bio-research plugin of Anthropic's knowledge-work-plugins repository, is called Verify Outputs and opens by checking that the nf-core run finished. One command lists the report file `multiqc_report.html` under the results directory, and the other searches the Nextflow log, `.nextflow.log`, for the success message.

```bash
ls results/multiqc/multiqc_report.html
grep "Pipeline completed successfully" .nextflow.log
```